Stream first, message second is the right order for only one of the two Python patterns that answer custom tool calls in Claude Managed Agents. It belongs to the simple streaming loop, a `with` block around `client.beta.sessions.events.stream(session.id)`. A developer who upgrades to the reference custom tool loop has to swap the steps and deliver the `user.message` before launching it. That loop begins by reading the session's history and ends at once if the latest turn is finished.